**Q: My understanding is that switching pr-review-crew to Managed Agents only moves the model loop, and the tools still run on my side. Is that correct?**

Yes. In the pr-review-crew quickstart from anthropics/claude-quickstarts, setting `CREW_RUNTIME=managed` runs the same crew of review agents with the model loop on Claude Managed Agents. The README calls this an adapter, and its code lives in `managed.py` and `managed_tools.py`. Every tool still executes in your own job, so you need the same setup as the default runtime, including `bubblewrap`, the jail that commands run in. The managed runtime also needs `ripgrep` installed, because its search tools use it. For a version with each step's tools in the cloud sandbox, the README points to a separate Managed Agents notebook in claude-cookbooks.